An Admin API key that has only the `read:plugins` scope gets a 404 if it tries to read a Plugin from an organization other than its own. The same holds for every key except a `read:org_audit` or `read:compliance_org_data` key created for all of a parent's linked organizations. Such restricted keys may supply only their own organization's ID as `organization_id` when calling Get Plugin, `GET /v1/organizations/plugins/{plugin_id}`, in the Plugins API for Claude Enterprise organizations.